To find opportunities to optimize AI spending, a team needs two pieces of information: which models are in use and how much that usage costs. The Claude Marketplace listing for Ramp Router says the product shows both, under the heading "Understand AI spend." It presents this visibility into usage and cost as a feature that comes alongside Ramp Router's request routing.